# Correlating Compliance API activities with SIEM events

A security information and event management (SIEM) system, such as Splunk, Datadog, Microsoft Sentinel or Cribl, collects events from many sources. The Claude Compliance API's Activity Feed returns `Activity` objects whose fields can be joined against those events.

| Field | What it joins to |
| --- | --- |
| `actor.user_id` | The identity provider's stable user identifier |
| `actor.email_address` | Directory email, when no stable ID is available |
| `actor.ip_address` | Network, VPN and endpoint logs |
| `actor.user_agent` | Endpoint and device inventory, and the client app behind the request |
| `created_at` | Any source, by time window |

Two of these fields identify a person, and they are not equally suitable. An email address can change. The `user_id` value is a stable, opaque identifier for the user account that is unaffected by a new email or display name, and the same account carries the same value in every Compliance API endpoint and activity payload. For that reason `user_id` is the primary join key and `email_address` is the fallback.

The `actor` object does not have one fixed set of fields. Its `type` is a discriminator, a value that tells the reader which kind of actor it is looking at, and it should be checked before any of the four actor fields above is read. An actor of type `user_actor` carries `user_id` and `email_address`. Some types, among them `anthropic_actor` and `scim_directory_sync_actor`, come without `ip_address` and `user_agent`, so those activities cannot be matched to network logs or device inventory through these fields.